**Getting generated files back out of a Managed Agents session**

*Uploading inputs was easy enough. Now my agent builds a report in Anthropic's cloud container and I have no idea how to fetch it. Does it have to upload the thing somewhere itself?*

No upload step is needed from the agent. In Claude Managed Agents (beta), anything the agent writes to `/mnt/session/outputs/` during a session is captured automatically by the Files API. Afterwards your application lists those files and downloads them.

This is the return half of a bidirectional file bridge. Reference data goes in through Files API uploads attached as session resources, and agent artifacts come out through the outputs directory. Tell the agent to save the report under `/mnt/session/outputs/`. Self-hosted sandboxes are the exception, since they lack that directory.